The TTL (time-to-live) that a server grants to a webhook subscription sets how much persistence it commits to under SEP-3415, the Model Context Protocol (MCP) Events Extension (created 2026-10-05, status Final). A server that wants soft in-memory state grants short TTLs, so that a crash never orphans a client and a vanished client never leaks resources. A server that grants long or no-expiry TTLs opts into persisting those subscriptions for the granted lifetime.